Priya leads a data team and wants the same add-on tooling to be present whenever a colleague tags @Claude in the team's Slack channel, whoever starts the conversation. @Claude is the agent that responds to such tags, backed by remote Claude Code sessions.

The way to get this is to attach the plugin to an identity profile, which is a named, reusable bundle of policy for @Claude. According to the `config-guide` skill of the claude-tag-troubleshoot plugin, plugins attached to a profile load in every session that the profile applies to. A profile applies through binding: it is bound to the organization, a workspace agent scope, or a channel agent scope. Priya attaches the plugin to a profile and binds that profile to her channel agent scope, and the plugin then loads in each session covered by that binding.